A scanned paper document saved as a PDF, with no text that can be extracted, gives Claude nothing it can cite through the Claude API. Its pages are images, and images are not citable. Developers planning to send PDFs should note that the PDF document type suits files with text content, since this restriction applies to the citations feature.